A network technician named Omar has a Lua script that misbehaves, and he also needs to see everywhere one of its functions is used before he edits it. His team has installed the Lua LSP plugin in Claude Code, but he has never used it and assumes he must learn special commands.

Using Lua LSP comes down to asking Claude for help with Lua code. The plugin's listing says Claude will then draw on the Lua Language Server for accurate completions, error detection and navigation. It gives two example prompts, and both match Omar's needs. For the misbehaving script, he can ask "What's wrong with this Lua code?" To see where the function is used, he can ask "Find all references to this function". The first request is a matter of error detection and the second of navigation.